**Q:** For Zoom RTMS media types, I assume that to get everything I have to OR every flag together. Is that how it's done?

**A:** No. According to the RTMS data types reference in the Zoom plugin for Claude (anthropics/knowledge-work-plugins), all media is requested with the single value `32`, which is the `ALL` entry of the `MEDIA_DATA_TYPE` enum. Bitwise OR is how you combine individual types when you want a subset. `AUDIO` is 1, `VIDEO` is 2 and `TRANSCRIPT` is 8, which gives these common combinations:

```
Audio + Transcript: 1 | 8 = 9
Audio + Video:      1 | 2 = 3
All media:          32
```

A bot that needs audio and a transcript would therefore use 9, and one that needs audio and video would use 3.